**Who can link** is an app setting that can limit signing in with Claude (beta) to members of the developer's organization. It applies even though a plain sign-in request needs no organization. A request counts as plain when it has only `openid`, `email`, `profile` or `offline_access` as scopes and no `connection_type`, and the approval page then skips organization selection. Any other request, Linked billing for example, needs one of the person's Claude organizations.